Computer use and browser use are the exceptions to a general Claude API rule: when a response holds several tool calls, the developer picks the execution order. Other tools can run concurrently, sequentially, or in a mix. A batch of calls for the computer use tool or the browser use tool must run sequentially, in the order the calls appear, and stop at the first failure. Calls that were skipped receive a `tool_result` with `is_error: true`, and each of the two tools defines the exact text to return for them.